Storage for Enterprise Frontier Safeguards (EFS), where retained Claude prompts and responses are kept, is set up through AWS when a platform serves end customers on Amazon Bedrock. The Claude Platform storage steps are replaced. The bucket and key are saved on each end customer's project, not on the account:

```bash
aws bedrock put-project-data-retention-storage \
  --project-identifier "$PROJECT_ID" \
  --model-provider anthropic \
  --storage-destination customer_managed \
  --storage-configuration "kmsKeyArn=arn:aws:kms:us-east-1:111122223333:key/1234abcd-12ab-34cd-56ef-1234567890ab,s3BucketArn=arn:aws:s3:::amzn-s3-demo-bucket,s3BucketOwner=111122223333" \
  --region us-east-1
```